**Q: Steps, please: change Allowed and Default inference geos for a workspace in the Claude Console. Also, why are mine greyed out?**

The steps are:

1. Open `platform.claude.com/data-controls/residency`. Should the **Data controls** page appear instead, look for its **Data residency** section.
2. Choose the workspace in the dropdown next to the **Data residency** heading.
3. Under **Inference geo**, pick the permitted geos in **Allowed** and the fallback geo in **Default**.
4. Click **Save**, then **Confirm**.

Disabled or missing menus can mean that your role does not allow the change, and then an organization admin has to make it for you. On Claude Models on Google Cloud (Anthropic managed), both settings are always read-only.